`jwks` is a read-only nested attribute of the `anthropic_federation_issuer` data source in the Anthropic Terraform provider. JWKS stands for JSON Web Key Set, and the attribute describes how signing keys are obtained for signature verification of the issuer's tokens. It does so through one of three nested blocks: `discovery`, `explicit_url` or `inline`.

```hcl
output "jwks" {
  value = data.anthropic_federation_issuer.example.jwks
}
```